An explicit admin approval is not the only route to a favorable outcome for a Claude Enterprise member who asked for a higher spend limit. The request also counts as resolved with approval when some other admin action raised the member's limit, or when Anthropic support raised a limit for the organization. The Spend Limits API reports all three cases with the status `approved`. When an admin declines instead, admins keep the ability to raise the member's limit directly whenever they choose, and the increase request shows the status `denied`.